Buyers using a used-boat negotiation coach can revise an offer they typed earlier. The app rewrites that old message and resends the whole conversation, including Claude's thinking blocks (the signed reasoning returned in earlier replies). After a model upgrade, every revised thread fails with a 400: `Invalid signature in thinking block ... bound to a different conversation`.

The Claude API is rejecting edited history replayed with thinking blocks. Which models do this falls into two groups:

- Claude Fable 5.2, Claude Mythos 5.2, Claude Opus 5.6 and Claude Sonnet 5.6 reject it on every account.
- Claude Fable 5.1, Claude Mythos 5.1, Claude Opus 5.5, Claude Sonnet 5.5 and Claude Haiku 5.5 return this error under preserved thinking.

The coach's developer stops rewriting past messages and keeps the transcript append-only, so a revised offer arrives as a new turn.